A public library's book-recommendation kiosk expects a rush during summer reading week. Its developer sets the kiosk workspace to 6,000 requests per minute, the call succeeds, and yet traffic never gets past 4,000.

The response from the Rate Limits API on Claude Platform explains it:

```json
{
  "type": "requests_per_minute",
  "value": 6000,
  "org_limit": 4000,
  "source": { "type": "workspace" }
}
```

`value` is the workspace's override, and `org_limit` is the organization's value for the same limiter type. The Set Workspace Rate Limits endpoint stores an override that exceeds the organization's value, but the lower of the two is enforced, which here is 4,000. Going higher means requesting a larger organization limit, which this API can't change.

Timing matters too: a change takes effect within about an hour, and the previous values apply until then. Setting these limits takes Admin API credentials and is unavailable on Claude Platform on AWS.